# Glossary of MCP tunnel terms on Claude Platform

These terms describe MCP tunnels on Claude Platform, a research preview feature of the Claude API.

**MCP tunnel.** A connection between a Claude Platform workspace and Model Context Protocol (MCP) servers in a private network, letting Claude Managed Agents or the Messages API call them. It does not serve claude.ai, which requires its own MCP tunnel in Claude Enterprise, with separate network requirements and a separate security model.

**Tunnel stack.** The two components you run inside your network: cloudflared and the proxy.

**cloudflared.** Cloudflare's open-source tunnel connector. It carries encrypted traffic from Anthropic to the proxy.

**Proxy.** Anthropic's routing component, the hop after cloudflared. It confirms that upstream IPs sit inside an allowed range and picks the destination server by hostname.

**Upstream MCP server.** The private server that finally handles a request.

**Tunnel hostname.** The name each exposed server receives under your tunnel domain, such as `docs.<your-tunnel-domain>`. You attach it to an agent in the Claude Console or give it to the Messages API through the MCP connector.

**Inner TLS.** Encryption from Anthropic's back end to your proxy, terminated with a certificate that only you hold. Neither Cloudflare nor another intermediary can read request or response payloads, although Cloudflare receives connection metadata.

**Programmatic access.** The recommended way for the stack to authenticate to the Tunnels API. Using Workload Identity Federation, the stack mints short-lived API tokens from your identity provider, fetches the tunnel token, and generates and registers a CA certificate on its own.

**Manual access.** The alternative, built on static credentials you supply: the tunnel token from the Console and a server certificate signed by a CA you register there.